The Messages API uses Claude's MCP connector (beta) on a per-request basis. Each request passes `mcp_servers`, which defines the remote Model Context Protocol (MCP) servers, and a matching `mcp_toolset` in `tools`. For a server that uses OAuth, the developer obtains the access token, refreshes it, and sends it as `authorization_token`.

```json
{
  "model": "claude-opus-5-6",
  "max_tokens": 1000,
  "messages": [{"role": "user", "content": "What's blocking the release?"}],
  "mcp_servers": [
    {
      "type": "url",
      "url": "https://mcp.example.com/sse",
      "name": "example-mcp",
      "authorization_token": "YOUR_TOKEN"
    }
  ],
  "tools": [
    {"type": "mcp_toolset", "mcp_server_name": "example-mcp"}
  ]
}
```